Model checks for `async_tools` happen at two moments in the Deployments API of Claude Managed Agents (beta). The first is when you set `async_tools` to `{"type": "enabled"}` on a scheduled deployment. The second is when you change the deployment's agent while async tools are already on. In either case the API looks at the agent's models, and the request fails with a 400 error if one of them does not support async tools.